Knowing the task tells you how deep to go in the Zoom Video SDK for Windows. To receive raw frames with `pipe->subscribe(res, myDelegate)`, you work at Level 5. Subscribing to video or share with `user->GetVideoCanvas()->subscribeWithView()` is Level 4, and fetching user objects with `session->getRemoteUsers()` is Level 3. Getting session info once the session is joined, as in `sdk->getSessionInfo()->getMyself()`, is Level 2. Controlling your own streams after SDK init, as in `sdk->getVideoHelper()->startVideo()`, is Level 1. The partner-built Zoom plugin's singleton hierarchy guide gives this mapping.